An IT administrator at a university is preparing a workstation so a researcher can let Claude use live Zoom tools. She has credentials in hand but needs to know where each one goes.

The Zoom Plugin for Claude, in Anthropic's knowledge-work-plugins repository, bundles definitions for three MCP servers, the Zoom-hosted services that provide those tools. The definitions expect bearer tokens in three environment variables:

```bash
export ZOOM_MCP_ACCESS_TOKEN="your_zoom_user_oauth_access_token"
export ZOOM_DOCS_MCP_ACCESS_TOKEN="your_zoom_docs_mcp_access_token"
export ZOOM_WHITEBOARD_MCP_ACCESS_TOKEN="your_zoom_user_oauth_access_token"
```

`ZOOM_MCP_ACCESS_TOKEN` is for the main Zoom MCP server, `ZOOM_DOCS_MCP_ACCESS_TOKEN` is for the Zoom Docs MCP server, and `ZOOM_WHITEBOARD_MCP_ACCESS_TOKEN` is for the Whiteboard MCP server. The placeholders point to the token type: a Zoom user OAuth access token for the main and Whiteboard variables, and a Zoom Docs MCP access token for the Docs variable. She replaces each placeholder with the real value.